**Sign out everywhere**, on the Members page at https://claude.ai/admin-settings, is the no-key counterpart of the Admin API's beta sign-out endpoint for Claude Enterprise. An owner who uses it on a member ends the same sessions, trusted devices and OAuth tokens as the endpoint, and removes the same push-notification registrations. The action is unavailable for the owner's own account; owners end their own sessions from their account settings in claude.ai.